**Surely a fixed prompt per Claude model is safe for preserved thinking? Nothing gets re-rendered; each prompt is constant.**

Constant per model is not constant per conversation. The Claude API's prefix check verifies that the content before a replayed `thinking` block, including `system` and `tools`, is unchanged. If model B runs that check and reads blocks from model A, which also runs it, B sees A's blocks under a different prompt or tool set and reports a prefix break.

Two cases get through. One is when the other model's blocks carry no conversation record, which was observed with Claude Opus 5. The other is when the current model cannot read the blocks at all: those are dropped by the model check and never prefix-checked. For models that do check each other, share one `system` and `tools`.